**Which header goes with progress notes from thinking on the Claude API**

Applications that want to surface Claude's brief notes between tool calls, giving users something to read during an agent's work, set `thinking.display` to `updates` on the Claude API. Anthropic announced this beta, progress notes from thinking, on September 1, 2026 as one of three for long conversations. The header that corresponds to it is:

```
thinking-display-updates-2026-08-18
```